`CLAUDE_CODE_OTEL_HEADERS_HELPER_DEBOUNCE_MS` is the Claude Code environment variable that sets the interval for refreshing dynamic OpenTelemetry headers. The value is a number of milliseconds, and the default is 1740000, which equals 29 minutes. Exporting 600000 before launching `claude`, as below, shortens the refresh interval to 10 minutes for that terminal session.

```bash
export CLAUDE_CODE_OTEL_HEADERS_HELPER_DEBOUNCE_MS="600000"
claude
```